**`claude_insights_report_archived`**

`claude_insights_report_archived` is the Compliance API activity type recorded when a Smart Report, an aggregate analysis of the organization's usage over a date range, is archived. Archiving hides the report from the organization's default report list. The action is taken by an organization admin or by the delegate who ran the report, meaning a member the organization allowed to run reports on a limited scope.

```
GET /v1/compliance/activities?activity_types[]=claude_insights_report_archived
```